Someone who only sorts incoming alerts for Enterprise Frontier Safeguards (beta) has no need for the prompts and Claude responses under investigation. On Amazon S3, that person reads Safety Case files (Anthropic's investigation requests) in `review-cases/` and Safety Notices in `review-notices/`. Reviewers read those as well, and they alone open message Transcripts in `transcripts/flagged/` and write answers to `review-responses/`. Anthropic recommends achieving this separation by splitting access to the Case bucket by prefix.